A turn-based loop is the Claude Code loop type that a user prompt triggers and that stops when Claude judges the task complete or needs more context. The summary table of "Loop engineering: Getting started with loops" (June 30, 2026) says that in this loop you hand off the check. It suits times when you're exploring or deciding, and the tool to reach for is custom verification skills.